**Q: Customer data in Loomi Connect: which tools?**

For customer data, Loomi Connect, the plugin that lets Claude work with Bloomreach Marketing and Search accounts, includes these tools:

- `get_customer_prediction_score`
- `get_customer_properties`
- `get_customer_property_schema`
- `get_customer_recommendations`
- `get_customer_schema`

Customers and events are among the Marketing and analytics objects that the plugin's read access covers. That access follows your existing Bloomreach IAM (identity and access management) permissions, so Claude can only see customer data that your user is already allowed to see. You need a Bloomreach account with Loomi Connect enabled, and you sign in through Bloomreach SSO (single sign-on).